**I planned to label my KMS key with `anthropic-org` as the name and our org ID as the value. Is that the format Claude CMEK expects?**

Not quite. The ID belongs in the label's name, and the value is `true`. A Google Cloud KMS key used as a Claude customer-managed encryption key (CMEK) carries this organization label:

```text
anthropic-org-<ORGANIZATION_UUID>=true
```

Replace `<ORGANIZATION_UUID>` with your Anthropic organization ID, written in lowercase and without the `org_` prefix. Verification fails unless the key has this label set to `true`.

The same rule covers a key that you already own. You can reuse it for CMEK, but add the organization label to it first.